**My helper agent gets updated often. How do I make the parent agent's Terraform config pick up each new version of it?**

Set the entry's `version` to the helper agent's own `version` attribute. In the Anthropic Terraform provider, `anthropic_beta_agent` exposes `version` as a read-only attribute, and referencing it is how an `agent` entry in `multiagent.multiagent_20261001.subagents.enabled.predefined_agents` follows new versions of the referenced agent. Leaving `version` out does not achieve this, because an omitted version stays at whatever was latest when you added the agent, until the entry's `id` or list position changes. With a helper resource named `helper`, the parent agent's setting looks like this:

```terraform
multiagent = {
  multiagent_20261001 = {
    subagents = {
      enabled = {
        predefined_agents = [{
          agent = {
            id      = anthropic_beta_agent.helper.id
            version = anthropic_beta_agent.helper.version
          }
        }]
      }
    }
  }
}
```